A university department's IT coordinator wants to tailor her onboarding guide to the way staff actually get into Claude: the company login, Google or Apple. She also noticed an unfamiliar name in the member list and wonders whose it was before.

Claude Enterprise audit logs answer both questions. Each sign-in method has its own value in the `event` column. `user_signed_in_sso` marks a sign-in via SSO (single sign-on) and carries the relevant `domain` in its event info. `user_signed_in_google` and `user_signed_in_apple` each carry the `email_address` used. `user_signed_out` records a user signing out of their account.

For the unfamiliar name, she looks for `user_name_changed`, whose event info holds `old_name` and `new_name`. Audit logs are available for Enterprise organizations only.